**We want traces from every Claude workspace except our sandbox. Do I have to tick the other twelve by hand?**

No. A Claude API OpenTelemetry destination receives spans from the workspaces that it covers, and its **Workspaces** setting has three options:

- **All:** every workspace in the organization, including the Default Workspace and any created later.
- **Selected:** only the workspaces that you pick.
- **All except:** the same as **All**, minus the workspaces that you pick.

Choose **All except** and select the sandbox in the search box under the options. New workspaces are then covered as well, whereas **Selected** would stay limited to the twelve you ticked.